Compaction on demand is the recommended starting point for adding compaction to an application on the Claude API. Compaction means replacing older turns with a summary that Claude writes on the server, and in the on-demand form the application decides when by sending a request. Anthropic's guidance is to use it wherever it is available. It shares beta status with compaction at a token threshold but covers more common use cases.